**What do I give up if I tell my Claude agent to hurry?**

A few points of score, according to Anthropic's internal, directional tests. The technique has two parts: tell the model that time matters, and show it how much time has elapsed. In those tests, agent runs took 7% to 47% less time. Because quality drops somewhat, this elapsed-time clock counts as a tradeoff lever on the Claude Platform and not as a free win like prompt caching. The range is wide, so run your own tasks with and without the clock and compare both duration and score before you ship it.